**`getEnvelopes` and pending contracts**

`getEnvelopes` is the DocuSign MCP tool that the contract-review skill in Anthropic's Small Business plugin uses to list pending contracts. The skill's DocuSign reference has Claude call it with a status of `sent` or `delivered`, which it describes as the statuses of envelopes awaiting recipient action:

```
Tool: getEnvelopes
Params: { status: "sent" }  // or "delivered"
```

The result is a list of envelopes, the DocuSign items that hold the documents to be reviewed.